Finished paragraphs pop onto the screen of a wedding-planning app, but the typing effect never shows. One service in the backend requested live text, and a second service feeds the couple's browser.

In Claude Managed Agents (beta, header `managed-agents-2026-04-01`), a stream with buffered events but no `event_start` or `event_delta` (the preview events known as event deltas) has two possible causes. The first is that this connection never opted in: `event_deltas[]` applies per connection, not per session, so the browser-facing service needs the parameter on its own stream. The second is that the turn never touched the thread being streamed, where a thread is one agent's own event stream within a multiagent session. Listing the threads with `GET /v1/sessions/{session_id}/threads` shows which one ran. In the Python SDK:

```python
for thread in client.beta.sessions.threads.list(session.id):
    print(thread.id, thread.parent_thread_id)
```

The primary thread has a null `parent_thread_id`.